# How Claude Tag Acts on Outside Services

Claude Tag, the second generation of the Claude app in Slack, works in channels under an **agent identity**. The term covers the service accounts Claude acts with: the Claude app in Slack, the Claude GitHub App on code, and the credentials an admin provisions for every other tool.

Those provisioned credentials live in **connectors**. A connector is a service that Claude Tag reaches with a credential of its own. An Owner or a Claude Tag admin adds one on the **Claude's connectors** tab under **Claude's access**. Each connector holds one or more credentials, such as an API key for the service, and they belong to the agent identity rather than to any user.

A credential reaches a request through **Agent Proxy**, the network layer that injects credentials into Claude's outbound requests. When a request matches the rules an admin set, Agent Proxy adds the credential at the network boundary, outside the sandbox. For Anthropic-hosted environments, Anthropic runs Agent Proxy. A self-hosted Agent Proxy is a separate thing, which an organization runs in its own network.

Where the conversation happens decides which access applies. A session in a channel uses the Claude Tag connectors that apply to that channel. A one-to-one DM with Claude uses the person's own account instead.

Consider a request in an engineering channel that needs data from an outside service. The connector for that service must apply to the channel, Claude's outbound request must match the admin's rules, and Agent Proxy then attaches the stored credential as the request crosses the network boundary.